SigV4 authentication is one of the two ways Claude Code authenticates to Claude Platform on AWS, the Anthropic-operated Claude API with AWS authentication and billing. Under this method Claude Code signs its requests with credentials found through the standard AWS credential chain. The chain covers environment variables, shared credentials in `~/.aws/credentials`, IAM roles, AWS SSO sessions, and any other source that the AWS SDK supports.